**Error codes of List Environments**

`claude_code_key_creator_not_member` and `organization_on_hold` are the two error codes listed for List Environments (`GET /v1/environments`), a beta method of the Claude API. Both come with HTTP status 400. The code is the value of `error.details.error_code` in the response body. These two are not the only possible failures, since any method of the API can also return the general HTTP errors.

```
error.details.error_code
  claude_code_key_creator_not_member   (HTTP status 400)
  organization_on_hold                 (HTTP status 400)
```